**Q: First thing the Claude Security plugin's Early Reachability Audit does?**

A: Step 1 tells Claude to record the pin that its starting instructions give. The pin is the fixed reference for the audit: every reachability claim is relative to it. The Early Reachability Audit is stage 2 of the attack-surface-analysis pipeline in Anthropic's Claude Security plugin for Claude Code, so a handoff from stage 1 may already exist. When one does, Claude is told to consume it, but only in a set order: it compares the handoff's pin with its own before using anything else that the handoff contains.